After revoking a setup token, a food-delivery company's engineer compares certificate fingerprints from every install with the list in claude.ai. One entry matches nothing, and nobody on the team remembers adding it.

For a Claude Enterprise MCP tunnel, an unexplained certificate authority (CA) under **Certificates** on the tunnel's page is handled in two stages. First, the engineer works with an Owner through the procedure for revoking an unused certificate. That procedure begins by ruling out an innocent cause, namely an old CA that an install still serves.

If the CA remains unexplained after that check, the team also follows the response for a compromised MCP tunnel. This applies even if the Owner has already revoked the CA. A setup token's holder can add a CA to the tunnel until the token is revoked or expires.